Describing a workflow by the kind of tool it needs, such as a data warehouse, a chat tool or a project tracker, keeps that workflow from being tied to one named product. Plugins in Anthropic's knowledge-work-plugins repository are written in this manner, according to the connectors document of the finance and accounting plugin, `finance/CONNECTORS.md`. That document states that plugins "describe workflows in terms of categories (data warehouse, chat, project tracker, etc.) rather than specific products", and its name for this property is tool-agnostic.